A size report at a 3D-printing shop assumes that every row describes a file. It prints the byte count of each note that the shop's quoting agent has saved on Claude Managed Agents, yet some rows are folders with no size to print.

`memories.list` on a memory store (public beta, `agent-memory-2026-07-22`; text files that persist across sessions) returns `Memory | MemoryPrefix` entries, so the loop should check `type`. A `"memory"` entry exposes metadata such as `path`, `content_size_bytes` and `content_sha256`. A `"memory_prefix"` entry is a directory-like node in a hierarchical listing and has just a `path`. In Python:

```python
for m in client.beta.memory_stores.memories.list(store.id, path_prefix="/"):
    if m.type == "memory":
        print(f"{m.path}  ({m.content_size_bytes} bytes, sha={m.content_sha256[:8]})")
    else:  # "memory_prefix"
        print(f"{m.path}/")
```

The report needs no file text, so the default metadata-only `"basic"` view is enough.